Asking the agent in riv2025-long-horizon-coding-agent-demo for a build, and following that build, both happen on GitHub in this archived Anthropic project. The request does not qualify until it has a 🚀 reaction, and that reaction must come from an authorized approver. Between being open and being closed, the request is labeled `agent-building` and afterward `agent-complete`. The entity that carries the reaction and the labels is the GitHub issue.